# Specification: preflight lint rules for OpenAI SDK requests bound for Claude

This linter inspects a Chat Completions request body before it reaches the Claude API's OpenAI SDK compatibility layer. A *block* rule predicts a 400 error. A *warn* rule flags a request that may succeed while doing less than its author expects, or that fails only on some models.

| Rule | Trigger | Scope | Level | Fix |
|---|---|---|---|---|
| L1 | `response_format` is `json_object` or `text` | All models | Block | Use `json_schema` with `strict: true` |
| L2 | The `response_format` schema has a keyword outside JSON Schema, such as `x-order` (`nullable` is exempt) | All except Claude 5.5 and earlier models | Block | Remove the keyword |
| L3 | `nullable` is on an object, beside `anyOf`, `allOf` or `$ref`, or inside `allOf` | `response_format` schemas | Block | Keep it to strings, numbers, booleans, arrays and enums |
| L4 | `temperature` below 1, or `top_p` other than `0.99` | Claude 4.7 and later, Claude Mythos Preview | Block | Omit both |
| L5 | An `input_audio` or `file` content part | All models | Block | Remove it; audio and file inputs are unsupported |
| L6 | `tool_choice` is `"required"` or a named function | 400 error on some models | Warn | Send `"auto"` |
| L7 | `strict` is set for function calling | All models | Warn | It is ignored; native Claude API structured outputs enforce schemas |
| L8 | `reasoning_effort` is present | All models | Warn | It is ignored |
| L9 | `temperature` or `top_p` differs from the Claude API default | Depends on the model | Warn | Text may lack the text watermark; omit both if it matters |

L1 and L7 concern different uses of `strict`. The `response_format` one is required, while the function-calling one does nothing.

Most unsupported fields beyond these are ignored without an error, so server responses won't reveal them.